Claude Opus models fall into two prompt caching price groups on the Claude API, quoted per million tokens. Opus 5.6 and Opus 5.5 cost $4 for base input, $5 for 5-minute cache writes, $8 for 1-hour cache writes, $0.20 for cache hits and refreshes, and $20 for output. Opus 5, Opus 4.8, Opus 4.7, Opus 4.6 and Opus 4.5 cost $5, $6.25, $10, $0.50 and $25 in those same categories.